Halfway through a long venue-booking form, a community theater's scheduling agent navigates away to check a holiday calendar and loses everything it typed. The developer's patch is to refill the form afterward.

The browser use tool on the Claude API (`browser_toolset_20260801`, here with `claude-sonnet-5-5` on the Messages API) lets Claude work in a second tab instead. It has four tab management members, all enabled by default:

- `new_tab` takes no input, opens a tab and makes it active.
- `list_tabs` takes no input and reports the tab inventory.
- `switch_tab` requires a `tab_id` and makes that tab active.
- `close_tab` requires a `tab_id` and closes that tab.

The calendar can open with `new_tab`, then `switch_tab` returns to the form and `close_tab` removes the extra tab. The theater's application executes each call in its own browser automation. The tool isn't currently available in Claude Managed Agents.